**`deployment_runs` in Python, `deploymentRuns` in TypeScript**

`deployment_runs` is the Python name of the deployment runs resource in Claude Managed Agents (beta), and it has two methods, `list` and `retrieve`. TypeScript spells the resource `deploymentRuns`. Both live under `client.beta.*`, where the Python and TypeScript SDKs share identical method names, so `list` and `retrieve` read the same in either language.

```python
# Python
client.beta.deployment_runs.list
client.beta.deployment_runs.retrieve
```

```typescript
// TypeScript
client.beta.deploymentRuns.list
client.beta.deploymentRuns.retrieve
```